`client.beta.files.upload` is the TypeScript SDK call that places a local file on Claude Platform so that a Claude Managed Agents session can use it as input. It belongs to the beta namespace and accepts a read stream in its `file` field. The object it returns has an `id`, which is the value you reference later when creating the session.

```typescript
import fs from "fs";

const file = await client.beta.files.upload({
  file: fs.createReadStream("data.csv"),
});
// file.id is referenced when the session is created
```